**`flock -n -E 99`**

In the cron entry for `scheduled_review.py`, the Claude Cookbook's Python Claude Agent SDK repository reviewer, `flock` wraps the script:

```
flock -n -E 99 .review.lock .venv/bin/python scheduled_review.py /path/to/your/repo
```

`-n` skips an invocation while the previous one still holds the lock. `-E 99` gives that skip its own exit code, which the entry's tail logs as `REVIEW-RUN-EXIT: 99`, so it never looks like a failure. One skip is normal overlap, while repeated skips mean runs are outlasting the schedule. Linux hosts get `flock` from util-linux. macOS has none by default, and Homebrew's `flock` formula provides one.